**Q: Can we put gross returns in large type on the fact sheet and tuck the net figure into a footnote?**

The SEC compliance checklist in Anthropic's Claude for Financial Advisors plugin would flag that layout. Its performance advertising checks, a snapshot of the SEC's Marketing Rule as of July 2026, require net performance to appear with at least equal prominence wherever gross performance is shown. The net figure must also cover the same time period and use the same methodology as the gross figure.

Another check on performance advertising concerns the regulator itself: the material may not state or imply that the SEC has approved or reviewed any performance calculation.